**Q: I figured the two "less thinking" flags in the Models API always match: a model supports both or neither. Can I check just one?**

Check them separately, because they can disagree. Claude Sonnet 5.5 shows this. The Claude Models API reports these values in its `capabilities` object:

```
thinking.types.between_tools.supported   true
thinking.types.disabled.supported        false
```

So Claude Sonnet 5.5 accepts `thinking: {type: "between_tools"}`, which turns off up-front thinking. It rejects `thinking: {type: "disabled"}`, the setting that turns thinking off, with a 400 error. Code that read only the first flag and then sent `"disabled"` would fail on this model. The `true` isn't a guarantee either: a `"between_tools"` request can still be rejected for another reason, such as an effort level the model doesn't allow with that setting.